The volunteer who looks after a village church's website has a list of small fixes: new opening hours, a clumsy headline and a request for a version in another language. She worries about breaking something she cannot repair.

For a site made with the WeInc connector, she can make these changes by chatting with Claude. By chat she can reword a headline, update hours, rename a service or translate the site. She can also add a service, product or question, or add a WhatsApp or Call button.

Her worry is answered by the way edits are saved: every change stores an undo point. Bigger design changes follow a different path. They open in the WeInc editor with her request ready to confirm.